An MCP server that cuts an agent's identity token into pieces, or encodes it differently, can still place it in a tool result in self-hosted Claude Managed Agents. The model then reads it, and so can whoever has read access to the session's events, among them the worker running the agent's shell and file tools. The gap exists because the server's substitution of `[agent token removed]` for the signed token covers plain echoes alone, such as a tool error message quoting it.